**`klaviyo-account-audit`**

`klaviyo-account-audit` is a skill in the Klaviyo Skills – Automations.app plugin for Claude. According to the plugin's marketplace listing, it audits a Klaviyo account and works from two kinds of input: sanitized settings and aggregate reports. It also prioritizes fixes in four areas, which are flows, consent, deliverability, and reporting.